**Worked examples: charts, slide decks, and session counts in Claude**

Three updates in Claude's changelog concern work that Claude produces or performs. Each example below applies one of them.

**Example 1: a chart in Claude Code.** A developer receives metrics results from an MCP server while working in Claude Code. Through easel, a new mod that is built into Claude Code, the developer can see charts under those results. The developer can also simply ask Claude Code for a chart.

**Example 2: a slide deck through a third-party provider.** An organization runs Claude Desktop through a third-party provider, and an employee wants a slide deck. If the installed version is 4.16336.0 or later, the employee can ask Claude for the deck and then edit it. The same applies to a design. The capability is in beta.

**Example 3: counting sessions.** The Claude Enterprise Analytics API now counts a chat in Chat and Cowork unified as a session on each UTC day that Claude successfully runs a Bash command or creates or edits a file in that chat. Consider one chat that spans three UTC days:

- On Monday, Claude successfully runs a Bash command, so the chat counts as a session.
- On Tuesday, Claude runs no Bash command and neither creates nor edits a file, so this rule is not triggered.
- On Wednesday, Claude edits a file, so the chat counts as a session again.

Under this rule, the chat counts on two of the three days. The counting change is rolling out gradually.